Counting identities for an allowlist, a developer at a vineyard tour company lists three: the itinerary agent, an inline agent used inside its session, and the outcome evaluation that runs in the session. She expects three separate access tokens at the booking MCP server.

Under workload authorization grants (WAG), there is only one among them. WAG is the Claude Managed Agents beta feature through which an agent calls an MCP server as itself, using a `wag` credential in a vault. Each agent normally gets its own access token for each credential, but inline agents and outcome evaluations are exceptions. Both use the token of the session's agent.

When she gives agent IDs to the server's authorization server, the inline agent needs no entry of its own, since it carries the itinerary agent's identity.